A toy shop manager is preparing for two busy weeks and wants posts spread over several days and several Pinterest boards. Plans may shift, so he also needs a way to push a post to another day or drop it altogether.

The plan-pin-schedule component of the MakeBox for Pinterest plugin for Claude covers both needs. It plans a Pinterest content calendar across days and boards, and it schedules each approved Pin with MakeBox for Pinterest. Approval comes before scheduling, consistent with the listing's statement that the user approves every Pin. The component also manages the queue in three ways: move, cancel and review results. If a delivery arrives late, the manager can move the related Pin. A Pin for a sold-out toy can be cancelled, and results can be reviewed afterwards.